Stressed, apoptotic or lysed cells can be spotted in single-cell RNA-seq data by the large share of their counts that comes from mitochondrial genes. Most tissues typically stay below 5%, while metabolically active cells can reach 10-15%. Cardiomyocytes and neurons are examples of cell types whose share is naturally higher, so the reading depends on context. This share is the mitochondrial content metric, abbreviated MT%, in `scverse_qc_guidelines.md`, a reference file of the single-cell-rna-qc skill in Anthropic's bio-research plugin.